Closing a job with a blank result looks tidy to the developer of a water utility's meter audit agent. The readings were all streamed to Claude earlier, so the last block has only the call's ID and a `completed` status. The request succeeds, and then Claude asks to wait for further readings.

The audit runs through async tools on the Claude Messages API, where a slow call receives `status: "running"` results until a final one ends it. The API accepts a `completed` result with no `content`, so no error reveals the problem. Claude might respond by calling `wait`, the tool that it uses when it has nothing else to do or say until a result arrives.

A brief closing line in `content` is the recommended form:

```json
{
  "type": "tool_result",
  "tool_use_id": "toolu_01",
  "content": "Job 27 has finished.",
  "status": "completed"
}
```